`CMA_SANDBOX_WORKSPACE_KEEP` controls idle cleanup, the deletion of an idle session's `/workspace` files, in a Docker Compose deployment of self-hosted Claude Managed Agents. Before a rollback, write down any value it has in the new release's `.env`, then put this line in both the old and new `.env` files:

```
CMA_SANDBOX_WORKSPACE_KEEP=0
```

If the line is missing, add it, because the default limit is 7 days. A release that has no idle cleanup is safe with the line present.